**`createMcpHandler` and the request context**

`createMcpHandler`, the HTTP entry point in v2 of the MCP TypeScript SDK, passes the request context to the server factory, the function that builds an `McpServer`. A factory can destructure `authInfo` from that context and use it to build a server instance for one authenticated caller. The mcp-builder skill's Node/TypeScript v2 guide gives the form of such a factory as follows, with the body left open:

```typescript
createMcpHandler(({ authInfo }) => ...)
```